**My script filters List Users with `roles[]=admin` for our Console org. I figured role names are universal, so can I reuse it as is for our Claude Enterprise org?**

No, the role names differ. On the Claude API's List Users endpoint (`GET /v1/organizations/users`), the values that the `roles[]` filter accepts depend on the organization type.

Console and API organizations accept `user`, `developer`, `billing`, `admin` and `claude_code_user`.

Claude Enterprise organizations accept `user`, `owner`, `primary_owner`, `membership_admin` and `managed`.

The only value on both lists is `user`. Since `admin` isn't an accepted value for Claude Enterprise, change the filter to the Enterprise roles you want, such as `owner`, `primary_owner` or `membership_admin`. The parameter is repeatable, and multiple values are OR'ed together.